**Keeping the first attempt fast and every server-side fallback standard**

A chat application may want `speed: "fast"` on its main Claude API call but standard speed whenever a refusal sends the request to another model. In server-side fallback, that takes an override on each fallback entry, since an entry's `speed` wins over the one inherited from the request. An override needs an entry to sit on, so the models have to be listed by name. The shortcut `fallbacks: "default"` can't do it, because no entry under it can set `speed`.